**Our Java sync job skips any user profile whose `updatedAt` hasn't moved, and it missed an Enterprise Frontier Safeguards change. Why?**

The timestamp isn't a reliable signal for this. A change in a customer's Enterprise Frontier Safeguards (EFS) status doesn't always update the user profile's `updated_at` field, named `updatedAt` in Java and PHP and `UpdatedAt` in C# and Go. The status can change while the timestamp stays the same, which means the field can't show which customers need another look.

Remove that filter from the EFS part of the job. Read the status itself from `programs.efs` by retrieving each profile with `GET /v1/user_profiles/{id}`, and compare it with the value you stored last time.